Mei, who coordinates content for a museum, has finished building her brand's writing rules with Claude. She has two questions: did the save work, and will she need to paste the rules in again next month?

The final part of the save step in the guideline-generation skill of Tribe AI's Brand Voice plugin answers both. Once the file is written, the skill tells Claude to confirm the location to the user as a full absolute path, in this form: "Guidelines saved to `<full-path>`. `/brand-voice:enforce-voice` will find them automatically in future sessions."

The path points to `.claude/brand-voice-guidelines.md` inside her working folder. `/brand-voice:enforce-voice` is the plugin's command for creating content with the guidelines. According to that confirmation, Mei can run the command in a later session and it will locate the saved file without her supplying it.